**Code review: summarizing Claude Academy enrollments in Python**

The function under review processes `BetaAcademyEnrollment` objects returned by the Claude API's beta List Academy Enrollments endpoint (`GET /v1/organizations/academy/enrollments`). That endpoint is for Claude Enterprise organizations without HIPAA readiness enabled, not for Claude Platform (Claude Console) organizations.

```python
def summarize(e):
    email = e["actor"]["email_address"]
    course = e["course_title"].upper()
    done = e["status"]["type"] not in ("enrolled", "in_progress", "withdrawn")
    return email, course, done
```

**Comment 1: unchecked actor.** The `actor` field names the member who owns the enrollment, as a `BetaAcademyEnrollmentUserActor`. Other actor types can be added, so the code must test `actor["type"]` before it touches `email_address` or `user_id`.

**Comment 2: the title is neither stable nor always present.** `course_title` is the course's current title in English, and it becomes null when the course is no longer offered to the organization. Calling `.upper()` on null raises an exception. Group by `course_id`, the `acco_`-prefixed course ID. The `acen_`-prefixed `id` identifies the enrollment itself, not the course.

**Comment 3: completion by elimination.** The `status` object reports how far the member got: `enrolled` (has enrolled), `in_progress` (has started a lesson), a completed status (has finished the course) or `withdrawn` (has withdrawn). The original line counts any unknown type as finished, which is the reverse of the rule. A `type` that the client does not recognize is to be treated as not completed.

In the revision, the caller passes `completed_type`, the `type` value of `BetaAcademyEnrollmentCompletedStatus`, and only an exact match counts:

```python
def summarize(e, completed_type):
    actor = e["actor"]
    email = actor["email_address"] if actor["type"] == "user_actor" else None
    label = e["course_title"] or e["course_id"]
    done = e["status"]["type"] == completed_type
    return email, e["course_id"], label, done
```